**Making an agent aware of a skill's bundled scripts**

For an agent to use the scripts that come with an Agent Skill, it should be told two things: which scripts exist and how to run them. The first is covered by listing each one with a brief description, for example `scripts/validate.sh` for validating configuration files and `scripts/process.py` for processing input data. The second is covered by ordered steps containing commands like those below. Both parts go in `SKILL.md`, under headings such as "Available scripts" and "Workflow".

```bash
bash scripts/validate.sh "$INPUT_FILE"
python3 scripts/process.py --input results.json
```